It is a mistake to assume that Foundry traffic is covered because your company already has a zero data retention (ZDR) arrangement with Anthropic. When requests reach Claude through Microsoft Foundry, the retention choices attached to your Claude Console organization play no part, and neither does ZDR enabled on some other Azure subscription. What matters is whether Anthropic has turned on legacy zero data retention (Legacy ZDR) for the subscription that these calls go to.